An authoritative look or a convincing tone does not show that a quote in a Claude response is real. Some quotes that Claude displays have no basis in fact, and more broadly, its writing can appear right while being very mistaken. Anthropic lists this among its examples of "hallucinating" information, a byproduct of current limitations in frontier Generative AI models such as Claude.